A real-estate brochure generator lists a backup model in `fallbacks`, so its developer is surprised when a continuation request is refused and no backup answers. The first request of the turn had paused, and the refusal came on the request that picked it up.

This is how server-side fallback works on the Claude API when the request enables Resumable Messages (beta, header `resumption-2026-10-08`). A resuming request, one that continues a paused turn, does not fall back. If Claude refuses it, the app starts the turn again.

There is one possible exception. If the turn had paused at `pause_turn`, a retry on another model might work instead. The app checks `stop_details.resumption`: with the type `available_on_other_model`, it can resend within 5 minutes with `resumption.token` set, `model` set to one that a fallback credit retry allows, and `fallbacks` left out.